**Worked example: changing the thinking budget and the prompt cache on Claude Sonnet 4.6**

Prompt caching lets a request read earlier prompt content from a cache, with a breakpoint marking what to cache. Extended thinking, the thinking type `"enabled"` with a `budget_tokens` value, interacts with it: altering the budget makes cached messages miss, and it can make cached tools and system prompts miss as well.

Consider three requests in one conversation on Claude Sonnet 4.6, with the breakpoint in the first message.

1. The first request uses a budget of 4,000. It writes 1,370 to the cache and reads 0.
2. The second keeps the budget at 4,000. It reads all 1,370 and writes 0.
3. The third raises the budget to 8,000. The read count drops to 0, and 1,370 is written again.

Holding `budget_tokens` steady across a conversation avoids the miss seen in the third request. Note also that the budget is a loose control. It isn't enforced, so actual thinking may come in below the number or above it, and `max_tokens` is what sets the hard limit.

A second caching constraint concerns cache pre-warming, which relies on a request with `max_tokens: 0`. With extended thinking that value returns a 400 error, which rules pre-warming out.

Claude Sonnet 4.6 marks extended thinking as deprecated, as does Claude Opus 4.6. Both models, and Claude Mythos Preview, support adaptive thinking and effort in addition to extended thinking.